**Where to put a skill so a session finds it**

To have a skill picked up from a GitHub repository, give it a directory of its own and place `SKILL.md` directly in that directory. A repository already arranged for Claude Code follows this layout, because the convention is shared. Claude Managed Agents (beta `managed-agents-2026-04-01`) scans one location only when a session on an Anthropic-hosted `anthropic_cloud` environment mounts the repository. The skill directories must sit in that location, which is the root-level `.claude/skills/` directory.

```
your-repo/.claude/skills/<skill-name>/SKILL.md
```